When the chat panel of the Claude Code VS Code extension shows a conversation, the sign-in screen isn't in view, and signing in to your organization's Claude apps gateway starts on that screen. To bring it up, enter `/` in the prompt box and look through the entries. Pick **Sign in to Cloud gateway**, or fall back to **Switch account** if the first one is missing. These steps assume that the gateway URL is set on your computer and that you run Claude Code v2.1.316 or newer.